Claude Console permissions are part of the prerequisites for Workload Identity Federation (WIF) from Google Cloud to the Claude API. The person doing the setup must be allowed to create three kinds of resources for the Anthropic organization: service accounts, federation issuers and federation rules. The Google side has a requirement as well, namely a Google Cloud project with a workload running on Cloud Run, Cloud Functions, App Engine, Compute Engine or Google Kubernetes Engine (GKE).